Traffic that arrives at your MCP servers from a Claude Enterprise MCP tunnel stack uses the ports and protocols set in your routes, so the route configuration tells you which outbound connections to permit. This traffic occurs at runtime rather than during install or upgrade. It comes from `mcp-proxy`, the proxy that is part of the tunnel stack.